**Q: Our team has a remote MCP server that wants a Bearer token on requests. Where does the token go when I register it with Claude Code?**

Put it in the `--header` option of `claude mcp add`. For a remote Model Context Protocol (MCP) server using the HTTP transport, supply the complete `Authorization` header in quotes:

```bash
claude mcp add --transport http secure-api https://api.example.com/mcp \
  --header "Authorization: Bearer your-token"
```

Here `secure-api` is the name given to the server, `https://api.example.com/mcp` is its URL, and `your-token` stands for your real token. The rest follows the normal `claude mcp add --transport http <name> <url>` syntax, which is the recommended way to connect Claude Code to remote MCP servers.